On a price-comparison site for camera gear, one large agent plans each product roundup and then does hundreds of small chores itself: pulling a lens weight out of a spec sheet, deciding whether a listing is new or used, sending a question to the right data feed. The roundups are slow and the bill keeps growing.

Those chores suit Claude Haiku 5.5, the fast, low-cost model for high-volume, latency-sensitive work. Classification, routing, extraction and sub-agent tasks are its typical jobs, a sub-agent being a helper that takes one piece of work from a lead agent. The developer leaves planning with the lead agent and sends each chore to a helper running Claude Haiku 5.5.

A teammate's ticket says only "use Haiku". That means Claude Haiku 5.5, which is the current Haiku, the default for that name, and the successor to Claude Haiku 4.5.